`query()` is the stateless function of the Claude Agent SDK for Python, suited to one-off calls that use built-in tools such as `Read` or `Grep`. It is separate from the `.query()` method of `ClaudeSDKClient`. An app that defines custom tools with `create_sdk_mcp_server`, which bundles them into an in-process MCP server, should choose `ClaudeSDKClient`, since the client's persistent transport handles the in-process MCP handshake.